Red marks a Critical usability finding, yellow a Moderate one and green a Minor one in the design report defined by Anthropic's Design plugin. That rating sits in the Severity column, between Finding and Recommendation. Inconsistencies are recorded in a different table, organized by element:

```markdown
| Element | Issue | Recommendation |
|---|---|---|
| [Typography/spacing/color] | [Inconsistency] | [Fix] |
```

Both tables come from the output template of the design-critique skill in the GitHub repository anthropics/knowledge-work-plugins.